**Q: If my Claude app wins most head-to-head comparisons, can I assume its outputs haven't all started sounding the same?**

You can't. A pairwise judge, the model call that picks the better of two outputs for one input, works case by case. It structurally cannot see cross-case mode collapse, which is every output converging on one style. Each of those similar outputs can individually score "better than baseline", so the win rate can look good while variety disappears across the set.

Where that convergence is a risk for your app, pair the judge with a programmatic or set-level diversity metric. The judge then covers per-case quality and the added metric covers sameness across cases.